**Decision Guide: Does Scholar Gateway Fit Your Research in Claude?**

Scholar Gateway by Wiley (Beta) is a connector that lets Claude draw on peer-reviewed journal articles. Four questions help decide whether it suits your work.

**Are you reviewing literature before an experiment or a research plan?** This is one of its common uses. With the connector, Claude can help identify, summarize and evaluate relevant literature, either one article at a time or in aggregation, and the insights come with citations.

**Do you need the latest research in a field of medicine or pharmaceuticals?** That is the other common use. Scholar Gateway (Beta) searches current literature from Wiley journals and research databases instead of relying on general AI knowledge, so its answers are backed by published evidence.

**Is your subject covered?** The datasets cover key STEM subjects. Life Sciences researchers can draw on over 300 journals in their field, which together cover over 900,000 research articles.

**Does your question depend on other publishers?** The Beta provides access to Wiley content only. Further publisher sources have been announced as coming later, so a review that must include journals from other publishers cannot rest on the Beta alone.

If the answers point toward using it, account for the subscription requirement. Someone who already subscribes to Wiley journals must upgrade after a trial period to allow AI access, and someone new to Wiley must subscribe, subject to a trial period.